**The structure of "Claude with Google Cloud's Vertex AI"**

"Claude with Google Cloud's Vertex AI" is a course on Claude Academy. It is organized as eight topic modules and a closing assessment, in this order:

1. Accessing Claude with the API
2. Prompt evaluation
3. Prompt engineering techniques
4. Tool use with Claude
5. Retrieval Augmented Generation
6. Features of Claude
7. Model Context Protocol
8. Agents and workflows
9. Final assessment

Each of the eight topic modules closes with a quiz, and the Final assessment consists of one more quiz, which brings the course total to 9. A completion badge is listed after the final assessment quiz.

The fifth module shows the pattern of lessons followed by a quiz. Retrieval Augmented Generation (RAG) opens with an introduction to RAG and continues with text chunking strategies, text embeddings, the full RAG flow and a lesson on implementing the RAG flow. The later lessons treat BM25 lexical search, a multi-index RAG pipeline, reranking results and contextual retrieval. The module's quiz is labeled quiz 5 of 9 and is listed at 6 minutes.

The last topic module before the final assessment is Agents and workflows. Three of its lessons are devoted to workflow types: parallelization workflows, chaining workflows and routing workflows. The remaining lessons cover agents and tools, environment inspection, and a comparison titled "Workflows vs agents".